Every line of the finished table shows its support, because a "ties to" column cites the general ledger (GL) query or document for that line. Accompanying the table is a pass/fail foot check on whether the schedule adds up from beginning to ending balance, and it states the unexplained delta whenever one exists. Together these make up the output of the roll-forward skill, which Anthropic includes in the month-end-closer plugin of its anthropics/financial-services repository.